Adding a customer-managed encryption key (CMEK) to a Claude Enterprise organization doesn't necessarily change search indexing at once. The key takes effect up to a day after you add it. From the moment it does, chats and project files that are added or updated get indexed under your key. Data written before that moment stays encrypted with Anthropic's key, and content added on the day you add the key might be missing from search until it's next updated.